The GrowthX plugin for Claude is used, according to its listing in the Claude plugin marketplace, to write and edit briefs and articles. The same listing says that it checks drafts against the workspace's Learned Rules, which is the name the listing gives to the rules that a draft is compared with. Both tasks are carried out through the GrowthX connector.